# Variables you give Claude Code and variables it gives you

Environment variables flow in two directions around Claude Code. Most are inputs that a person sets to change behavior. Some are outputs that Claude Code writes into the processes it starts.

An input can redirect where Claude Code keeps its state. `CLAUDE_CONFIG_DIR` names the configuration directory, and assigning a different one per account lets multiple accounts run side by side:

```bash
alias claude-work='CLAUDE_CONFIG_DIR=~/.claude-work claude'
```

An input can also expose something otherwise invisible. When the You should know mod displays no notes, it is hard to tell whether it is checking at all. On v2.1.287 or later, setting `CLAUDE_CODE_YOU_SHOULD_KNOW_DEBUG` to `1` prints a line above the prompt for each of the mod's last three checks in the session, which confirms that it is working.

`CLAUDE_EFFORT` is an output. Claude Code sets it automatically in Bash tool subprocesses and in hook commands, recording the effort level setting at the moment the subprocess starts. The possible values are `low`, `medium`, `high`, `xhigh`, and `max`, and the value matches the `effort.level` field that hooks receive. The variable exists only when the current model supports the effort parameter, so a script that reads it should handle its absence:

```bash
if [ -n "$CLAUDE_EFFORT" ]; then
  echo "effort level: $CLAUDE_EFFORT"
else
  echo "effort level not provided"
fi
```

Run by Claude through the Bash tool with effort set to `high` on a supporting model, this script prints `effort level: high`. With a model that lacks the effort parameter, it takes the second branch.